An admin who adds a tool rule to an MCP server, hoping to stop members from selecting "Always allow" in the Claude for Microsoft 365 add-in, gets a different result: the server disappears from the add-in altogether. Members no longer see it, and neither the add-in nor the Enterprise Admin Console says why. The cause is the server's "Tool policy". A single rule there, of any value, keeps the add-in from connecting, which is why a tool policy can't serve as a way to remove that button.